To work with the plugins, repositories, credentials, domains or targets of one Claude Tag bundle, requests go to paths beneath `/v1/organizations/claude_tag/bundles/{bundle_id}/`. Go developers reach those paths through anthropic-sdk-go, the Anthropic Go SDK, which gives each of the five its own beta sub-resource. The names match the final path segments, and all of them hang off `client.Beta.Organization.ClaudeTag.Bundles`.

```text
.../bundles/{bundle_id}/plugins       -> Bundles.Plugins
.../bundles/{bundle_id}/repositories  -> Bundles.Repositories
.../bundles/{bundle_id}/credentials   -> Bundles.Credentials
.../bundles/{bundle_id}/domains       -> Bundles.Domains
.../bundles/{bundle_id}/targets       -> Bundles.Targets
```